Few photos, no video, no alt text and a weak main photo are the four shortfalls that one skill in the Bulk Photo & Video Upload for Etsy plugin for Claude looks for across Etsy listings. After finding them, it says what the seller should add first. A seller asking which listings need better photos, or requesting a photo audit, is the case for find-photo-gaps.